In the Claude Console, **Add destination** both starts and finishes the creation of an OpenTelemetry destination. Go to https://platform.claude.com/settings/opentelemetry and click it to open the form. Fill in the fields, which include an optional **Name** like "Acme's observability platform", then click **Add destination** once more to save. Anthropic then sends traces of your organization's Claude Platform activity to the third-party provider's endpoint, in accordance with your provider terms and access controls. The provider holds what is delivered, outside Anthropic.